On her first day with a new accounting extension in Claude, an office manager at a landscaping firm can't tell what it covers. She would like an overview before asking it to handle anything specific.

With the Jaz Accounting plugin, the marketplace listing gives a direct way to get one: ask the agent this question.

```
what can you do?
```

The listing says this returns the full map of the plugin's operations. The question is useful because of how Jaz Accounting works: according to the listing, it has 358 reachable operations but lists only 3 meta-tools and loads the rest on demand. Asking "what can you do?" is the listing's stated route to seeing the whole range.